**I'm totally new to Markifact and just found its Google Search Console plugin for Claude. Does it come with anything that shows me the ropes?**

It does. The Google Search Console by Markifact plugin in the Claude marketplace includes a component called `getting-started`, which is meant for onboarding or for guidance on the plugin's workflow. Its description says that it teaches how to use the Markifact plugin for three kinds of work: discovering and running marketing operations, selecting connections and accounts, and working with files. A newcomer who is unsure how to pick an account, for example, is asking about a topic that `getting-started` covers.